**Shorter replies without repeating yourself**

A sales team finds Claude's answers in #deals too long, and one rep types "keep it brief" at the end of every request.

Claude Tag (Claude in Slack) has channel memory for this: what Claude retains about how a channel should behave, such as format, tone and when to respond. Anyone in the channel can write to it by stating the preference and asking Claude to remember:

```text
@Claude remember for this channel: keep replies to three sentences unless someone asks for detail.
```

The rep can verify what stuck by asking Claude what it remembers about the channel.

Channel memory reaches that channel only, so #deals gets short replies while other channels are unaffected. It reaches the whole workspace only if Claude saves it as a workspace note from a public channel.